A site reliability engineer at a travel agency is writing an alert. When an agent deployment stops by itself after a failed run, she wants the message to say what went wrong instead of only reporting that it stopped.

For Managed Agents deployments in the Claude API's beta Deployments API, that detail is `BetaManagedAgentsDeploymentPausedReasonErrorObject`, the error that triggered an auto-pause. It matches the failed run's `error.type`, so her alert can tie the pause to the run that failed. The type is a union of 14 variants. Three of them cover an archived environment, an archived agent and an environment that was not found:

```
BetaManagedAgentsEnvironmentArchivedDeploymentPausedReasonErrorObject
BetaManagedAgentsAgentArchivedDeploymentPausedReasonErrorObject
BetaManagedAgentsEnvironmentNotFoundDeploymentPausedReasonErrorObject
```

Her code has to allow for the other 11 variants as well.